**Q: Hi! Total beginner. If I never set a reply mode on a Slack channel, how does Claude Tag behave there?**

That depends on what people did in the channel. The reply mode (`reply_mode` in the Claude Tag API, a beta for Claude Enterprise organizations) decides how Claude takes part. With none stored, there are three outcomes:

- Someone chose a mode in Slack that isn't stored: that mode applies.
- Someone attached the channel to an on-call setup before Claude's first use: it can start at `always_awake`, and that person can pick another mode.
- Neither happened: Claude uses `automatic`.

Under both `automatic` and `always_awake`, Claude reads the channel and replies when it can help. Only under `automatic` can it stop reading a quiet or busy channel on its own.